**Q: I've used Claude for a while and want to confirm two things before I tell my family. Linking apps like Instacart or Uber works whichever Claude plan you're on, and on a phone it's still a beta feature. Correct?**

Both points are correct. Anthropic's Claude changelog entry announcing fifteen everyday app connectors states: "Connectors are on all plans, and on mobile they're in beta." Connectors are the links that let Claude work with outside services, and the entry's summary says you can connect AllTrails, Instacart, Spotify, Uber and eleven more apps "on every plan." No plan is left out. The one qualification concerns the platform: as of that announcement, Claude connectors on mobile carry beta status.